Nested sessions came to the Code tab of Claude Desktop in third-party (3P) deployments with v3.1623.0 on 2026-10-20, for local and SSH sessions. With this feature, Claude can start a task in a separate session. The new session appears under the original one in the sidebar and reports back to it. Each nested session sends its own requests to the organization's inference provider.